The record of Safety Correspondence that Anthropic keeps is readable by authorized Anthropic personnel and has no prompts or responses in it. Safety Correspondence, in Enterprise Frontier Safeguards (EFS, in beta), means Safety Cases, Safety Notices, and your Safety Case Responses. Anthropic keeps this record wherever your Safety Cases are delivered, including when they go to a bucket in your own cloud account, so that bucket isn't the only record.